Preloading and language selection are two setup steps that the views of the Zoom Meeting SDK for Web treat differently. With the embeddable Component View, preloading is not needed and the language is simply an option at initialization, shown below as `language: 'en-US'`. The full-page Client View has a call for each step, preloading through `preLoadWasm()` and loading its language through `i18n.load()`.

```javascript
await client.init({
  zoomAppRoot: meetingSDKElement,
  language: 'en-US',
  patchJsMedia: true,
  leaveOnPageUnload: true,
});
```